`~/Documents/Receipts` is the default folder searched for the target month's receipt files, though Claude is told to ask the user for the path. That folder scan depends on the Desktop connector being available. When it is not, the receipts check still happens in another form: the user is asked to confirm the expenses for which they have receipts, so the step does not quietly drop out of the close. Both routes are set out in Step 5 of month-end-prep, a skill in Anthropic's Small Business plugin.